`send_`, with its trailing underscore, is the Ruby SDK method under `client.beta.sessions.events` that delivers events to a Claude Managed Agents session. The underscore avoids shadowing `Kernel#send`. Its first argument is the session ID, followed by the keyword `events:`, which takes an array. A user turn is one hash in that array: `type` is `"user.message"`, and `content` is itself an array of blocks, such as a text block.

```ruby
client.beta.sessions.events.send_(
  session.id,
  events: [{
    type: "user.message",
    content: [{type: "text", text: "Review the auth module"}]
  }]
)
```